A warehouse inventory agent built on the Messages API uses Claude Sonnet 5.5 and sets its thinking type to `between_tools`. After the developer points it at `claude-opus-5-6`, requests are rejected.

Claude Opus 5.6 does not accept the `between_tools` thinking type. The fix is to omit `thinking` or set its type to `"adaptive"`:

```json
{"thinking": {"type": "adaptive"}}
```

Either choice leaves adaptive thinking on.

Two further differences from Claude Sonnet 5.5 belong on the developer's list. Claude Opus 5.6 has a data retention requirement, and a request can return a 400 error if it isn't met. Its default effort is also lower than on Claude Sonnet 5.5, so an inventory agent that relied on the default will run at a lower effort level after the switch.